**Claude Sonnet 5 as the default auto mode classifier**

Claude Sonnet 5 receives Claude Code's classifier requests by default. The classifier is the model that reviews actions in auto mode so that you aren't prompted for them. One status value narrows what it sees: when `/status` shows `Auto mode server` as `Enabled`, the server reviews actions as part of the session's model requests, and Claude Code sends classifier requests only for calls outside that server review.